**Two events that close the redeploy path to 0.18.0 and earlier**

Operators of self-hosted Claude Managed Agents can leave an upgrade by one of two routes, and the database decides which one is open. Each upgrade migrates the database, and that migration has no reverse. When the old release (the one that ran before the upgrade) accepts the migrated database, you redeploy it and every record survives. When it refuses, you restore your backup, and whatever was written after the backup started is gone.

For releases 0.18.0 and earlier, two events are known to cause a refusal:

1. **A dynamic workflow run has started.** One run by one agent is enough, and it counts even if it failed.
2. **Every server has had the `skills.store` setting at the same time.** Taking the setting out afterward does not change the result.

Once either has happened, the only way back to those releases is a restore, with the data loss that comes with it.

The first event can be prevented. Setting `workflows.enabled` to `false` stops an agent from starting the first run. An operator who has just upgraded from 0.18.0, and who wants a lossless return to remain possible, sets it before any agent starts a workflow.

If you can't tell whether the old release will accept the database, attempt the redeploy. A release that refuses the database doesn't modify it, so the restore is still available afterward. The attempt carries a separate risk on older targets: after a redeploy of 0.16.x or earlier, sessions that the new release served can fail or end, and they can lose their `/workspace` files.